`strict: true` can be set on at most 256 tools in one Claude API request to Claude Opus 5.6 or Claude Sonnet 5.6. The setting enables strict tool use, the structured outputs feature that holds a tool's inputs to its schema. The figure is a per-request count of strict tools, and it is the limit for these two models specifically.